An employee whose employer holds rights to intellectual property that includes the employee's Contributions to Claude for Legal represents that one of three things is true: permission was received to contribute on behalf of the employer, the employer waived those rights for Contributions to Anthropic, PBC, or the employer executed a separate Corporate CLA, a corporate Contributor License Agreement, with Anthropic. Every Contributor also represents being legally entitled to grant the license. Both representations make up section 4 (Legal Entitlement) of the Individual Contributor License Agreement v2.2.